**Questions and answers: legacy systems in healthcare and pharma**

*Why does Anthropic's Code Modernization Playbook discuss healthcare and pharma?*
It is one of four sectors that the playbook calls ripe for disruption, alongside financial services, retail and manufacturing. All four remain heavily dependent on legacy systems, which the playbook says creates an opening for innovative competitors to win market share with superior digital experiences and operational efficiency.

*Which systems does it single out?*
The playbook points to aging drug development and clinical trial infrastructure, and specifically to statistical computing systems that run SAS or proprietary languages. It says these often lack the flexibility to incorporate modern AI/ML capabilities.

*What would those capabilities offer?*
The claim is hedged. AI/ML "could potentially" speed up the identification of drug candidates or improve trial outcome predictions.

*How do researchers feel the constraint?*
They frequently meet limits left over from older technology. The playbook's example is genomic data that must be processed in batches, although contemporary systems can handle it in real time.

*What does a change of language bring, according to the playbook?*
Speaking of organizations in general, it says that those leaving proprietary systems for Python unlock data science and machine learning capabilities, and that those going from C to Java gain thousands of open-source libraries. The wider point concerns ecosystems: libraries, tooling and active communities accelerate development and cut the need to build custom solutions for common problems.